**Configuring a status line in Claude Desktop's managed settings**

Administrators who want to configure a status line in Claude Desktop supply an object, not a single value, and that object holds a string member called `command`. Deployments that use JSON, whether in a local file or through bootstrap configuration, nest the object in `appearance`:

```json
{
  "appearance": {
    "sessionStatusLine": {
      "command": "<string>"
    }
  }
}
```

The setting was introduced in v4.4212.0, released 2026-10-29, and its MDM key is `sessionStatusLine`.